Identity and business verification on Claude is being rolled out by Anthropic for a few use cases. A verification prompt might appear in three kinds of situations: when a user accesses certain capabilities, during Anthropic's routine platform integrity checks, or as part of other safety and compliance measures. Identity verification confirms who an individual is, and business verification is completed on behalf of an organization.